**Will retrying the same request clear this 400?**

*Creating a Claude Managed Agents session with async tools fails with a 400. `error.details.error_code` says `"async_tools_unsupported"`. I've wrapped it in a retry loop with backoff, figuring it's temporary.*

Change the request instead of repeating it. That code means one of these: a model doesn't support async tools, they aren't offered to you as the caller, or they aren't offered for this session's configuration. The fix is to create the session again without the `async_tools` field. In Python:

```python
session = client.beta.sessions.create(
    agent=AGENT_ID,
    environment_id=ENVIRONMENT_ID,
)
```

This session has async tools disabled, so the agent does nothing else until its tool calls have results. Tell the user that the session fell back to that behavior.